**Choosing Among the Six Playground Templates**

The Playground plugin from the Claude marketplace generates interactive HTML explorers that it calls playgrounds, and it offers six built-in templates for them: Design Playground, Data Explorer, Concept Map, Document Critique, Diff Review and Code Map. The subject to be explored decides which template fits.

**If the subject is how an interface looks,** choose Design Playground. It is meant for exploring visual components such as buttons, cards and typography.

**If the task is to assemble a query or a pattern,** Data Explorer is the match. Its purpose is constructing SQL queries, API calls and regex patterns.

**If the material is a body of knowledge,** Concept Map applies, because it serves knowledge mapping and educational tools.

**If the work is a review in which items are accepted or turned down,** Document Critique is the template built for it. It supports review workflows with approve/reject actions.

**If the review concerns code,** Diff Review handles it line by line.

**If the goal is to see how a codebase fits together,** Code Map visualizes codebase relationships and data flow.

Two pairs of templates overlap in subject and are easy to confuse. Document Critique and Diff Review are both for review, but the first provides approve/reject workflows and the second provides line-by-line code review. Concept Map and Code Map both have "Map" in their names, but one maps knowledge and the other maps a codebase.